Money a business expects to close is different from money it has earned, and a growth report that blurs the two misstates revenue. For this reason Claude is told to treat the deal values in a CRM as forecasts and never to show weighted pipeline as earnings. The rule accompanies the HubSpot funnel guidance in growth-pulse, one of the skills in the Small Business plugin from Anthropic.